`POST /v1/organizations/invites`, the beta Create Invite endpoint of the Claude API, has three body parameters. Two are required: `email`, a string in email format that holds the user's address, and `role`, the role for the invited user. The third, `rbac_group_ids`, is an optional array of strings. The `anthropic-version` header is optional too.

```json
{
  "email": "user@example.com",
  "role": "user"
}
```